A marina's berth reservation agent resends the same harbor rules and tool definitions on every Claude API call. Its Java developer has two questions: where a reuse marker can go, and how to confirm that it does anything.

Prompt caching answers both. The Claude Java SDK offers `.cacheControl(CacheControlEphemeral)` in three places: on `TextBlockParam.builder()` for a block of text such as the harbor rules, on `Tool.builder()` for a tool definition, and at the top level of `MessageCreateParams.Builder`. The call looks like this:

```java
.cacheControl(CacheControlEphemeral.builder().build())
```

Confirmation comes from the usage figures on the response:

```java
System.out.println("created: " + response.usage().cacheCreationInputTokens());
System.out.println("read: " + response.usage().cacheReadInputTokens());
```

Logging `cacheCreationInputTokens()` and `cacheReadInputTokens()` over several consecutive reservations shows whether the agent's requests are hitting the cache.